Claude Fable 5.1's writing was its standout quality, according to a customer testimonial on the Claude Platform page that also discusses Canva Code. The speaker described the writing as "more understandable, more meaningful," and said the model followed the customer's writing guidance better. In blind tests against Fable 5, the speaker preferred both the writing and the output of Fable 5.1.